Four tickets landed on Wen's desk in the week his company began adopting Claude Code. One team codes inside containers and wants to know how the tool fits there. Another asks how people sign in. The network group wants to know what to configure on the corporate network, and the platform group asks about the gateway it uses for language model traffic.

Each ticket has a matching Claude Code guide in the Reference list on Claude Academy's "Set up and govern Claude Code" page. The container question goes to "Development containers," and the sign-in question to "Authentication." The network group needs "Enterprise network configuration," while the platform group needs "LLM gateway configuration," where LLM stands for large language model. Wen, the systems administrator, can answer each ticket with the right guide.